An endpoint might see a Claude Managed Agents resource reported as deleted and only afterward see it reported as archived. It might also learn that a session is idle (`session.status_idled`) ahead of hearing that the outcome grader finished an iteration (`session.outcome_evaluation_ended`). A state machine that advances on arrival order would go wrong in both cases, so base it on the fetched resource. Such sequences are expected, because webhook delivery has no ordering guarantee.